Mei-Ling, a platform engineer, suspects that someone once committed a password to the repository, and she also wants the application code, container setup and infrastructure files checked. With the Opsera DevSecOps plugin from the Claude plugin marketplace, she runs one command:

```
/security-scan
```

It scans the codebase for vulnerabilities and secrets. The plugin's security scanning covers four areas. SAST, or static application security testing, inspects source code without running it. Container security looks at containerized parts of the project. Infrastructure-as-code checks cover the files that define infrastructure. Secret detection looks for credentials left in the code, which addresses Mei-Ling's first worry. The plugin's listing says findings arrive with severity ratings and remediation steps.